`daily-production-report` is a skill in the Claude for Manufacturing plugin, published in the anthropics/claude-plugins-official GitHub repository. It produces a plant's morning production report. The report covers output against plan by line, cell and product, and OEE (overall equipment effectiveness) with availability, performance and quality shown separately. It ranks the downtime log both by minutes and by frequency, and prices scrap and downtime in dollars with the rate assumption stated. Week-over-week movers and the exceptions needing a decision today complete the page.